"How many of our keys were never assigned to a team?" The engineering manager at a weather-data company gets that number from a script that counts Claude API keys whose workspace value is empty.

That count was ambiguous under API version `2023-06-01`. An API key's `workspace_id` held the ID of the workspace it was scoped to, but it was `null` both for default-workspace keys and for organization keys. Version `2026-10-21` of the Admin API removes the field and offers `scope`, so the script can test for the Default Workspace directly:

1. Call List Workspaces with `include_default=true`.
2. Take the ID of the workspace named `"Default"`.
3. Count the keys whose `scope.workspace_id` equals that ID.

Organization keys stay out of the count, since their `scope` is `{"type": "organization"}` and has no `workspace_id`.